**Q: Claude built me a task tracker and it works, but I wish late items stood out. Am I stuck with the first version?**

You aren't. After Claude builds an artifact such as a tracker (an artifact is a piece of work Claude creates from a chat), you can keep changing it by asking in the conversation. That includes how the tracker works as well as what it contains.

For your case, tell Claude: "Add color-coded status labels to any task that's slipping or overdue." You can continue making requests like this until the tracker is ready, then add your teammates to it. The artifacts you can make and share vary with your Claude plan.